Priya tutors high school physics in the evenings. She keeps a sketchpad beside her laptop, because a paragraph from Claude about forces on a ramp often sends her off to draw the thing herself before she can follow it.

She can leave some of that drawing to Claude. When a visual is the clearer answer to a question, Claude builds one as part of its chat response, shaped to what was asked. It might be a diagram she clicks into while Claude explains, a chart she filters while asking follow-ups, or something that plays when the concept is a sound. These inline visuals stream in alongside the text, and the conversation keeps going afterward, so Priya can ask her next question and Claude draws the next one.

The feature works on claude.ai on the web and in the desktop apps, on all plans while in beta, but not yet on mobile.